A consultancy is building three Model Context Protocol (MCP) clients: a TypeScript one and a Swift one that must display interactive panels within a chat, and a Go service that signs in with nobody at the keyboard. The lead wants to know what the libraries give them.

The panels call for MCP Apps (`io.modelcontextprotocol/ui`), which renders interactive HTML interfaces inline in the conversation. The service calls for OAuth Client Credentials (`io.modelcontextprotocol/oauth-client-credentials`), machine-to-machine auth without interactive user login. The community-maintained MCP Extension Support Matrix lists the MCP TypeScript SDK as supporting MCP Apps via the `ext-apps` repository, the MCP Swift SDK with partial MCP Apps support, and the MCP Go SDK with partial support for OAuth Client Credentials. The TypeScript team starts from `ext-apps`, and the Go team checks the `ext-auth` repository for the latest implementation status.